On a Windows computer running Claude Desktop, a Cowork command that fails after a long wait, or a workspace that stops, can be a sign that memory ran out, and usually no message mentions memory. This can happen because, since v18.19841.1 on 2026-12-01, third-party (3P) deployments claim memory as needed so that low-memory computers can still start Cowork's workspace.